**Updating a single Zoom Virtual Agent article is a PATCH, isn't it?**

No, the update is a PUT. In the Knowledge Management part of the Zoom Virtual Agent API, a single article lives at `/km/kbs/{kbId}/articles/{articleId}`, where the placeholders identify the knowledge base and the article. The Virtual Agent reference in the partner-built Zoom plugin for Claude lists three operations on that path, and none of them uses PATCH. GET retrieves the article, PUT updates it and DELETE removes it:

```
GET    /km/kbs/{kbId}/articles/{articleId}   GetArticle
PUT    /km/kbs/{kbId}/articles/{articleId}   UpdateArticle
DELETE /km/kbs/{kbId}/articles/{articleId}   DeleteArticle
```

The last column shows each operation ID: `GetArticle`, `UpdateArticle` and `DeleteArticle`.